Copying the naming pattern seen on files and skills, a developer at a vineyard-tour booking site typed "Create" and "Delete" permission names for the organization's externally held keys. The provisioning script is still refused on both calls.

External key routes on Claude Platform on AWS use different verbs in AWS IAM. Adding a key with `POST /v1/organizations/external_keys` requires `RegisterKey`, and `DELETE /v1/organizations/external_keys/{id}` requires `DisableKey`. The read routes follow the familiar pattern: `ListKeys` for `GET /v1/organizations/external_keys` and `GetKey` for `GET /v1/organizations/external_keys/{id}`. A script that calls all four routes needs:

```text
aws-external-anthropic:RegisterKey
aws-external-anthropic:DisableKey
aws-external-anthropic:ListKeys
aws-external-anthropic:GetKey
```

Since the two write actions begin with `Register` and `Disable`, wildcards such as `aws-external-anthropic:Create*` and `Delete*` do not match them. CloudTrail classifies external key actions as Management events.